**How a service account gets archived in the Claude API**

Archiving a service account takes an `org:admin`-scoped OAuth access token, because an Admin API key is refused for this action. With that token, the caller issues a **POST** to `/v1/organizations/service_accounts/{service_account_id}/archive`, filling in the identifier of the account concerned. The trailing `/archive` segment sets the request apart from an update, which is a POST to the same path without it. The Claude API's beta reference calls the operation Archive Service Account.